Staying below Canva's rate limit of 100 requests per minute per token calls for spacing out the work. One recommended approach sends all 3 candidates for a single row at once, waits 30 seconds, and then moves to the following row. Roughly 12 designs per minute, "well under the quota," is the rate claimed for this pacing in the gotchas file of canva-creator, a skill in Anthropic's small-business plugin.